Value objects and the builder pattern shape the official Claude API client for PHP, which Anthropic publishes on Packagist as `anthropic-ai/sdk` (latest `1.25.0`). A project that instead runs in Bun, Deno, Node.js, or a browser needs Anthropic's TypeScript SDK. Its npm name differs by a single character at the front, `@anthropic-ai/sdk`, and its latest version happens to be `1.25.0` too.